**Q: Which class do I import for a file mount in a Claude Managed Agents session? PHP, and autocomplete isn't helping.**

Import `Anthropic\Beta\Sessions\BetaManagedAgentsFileResourceParams`. It describes one file mount, meaning an already uploaded file plus the path at which the session gets it. Build it with the static `with` method:

```php
use Anthropic\Beta\Sessions\BetaManagedAgentsFileResourceParams;

$mount = BetaManagedAgentsFileResourceParams::with(
    fileID: $file->id,
    mountPath: '/data.csv',
);
```

Here `$file` is the object returned by `$client->files->upload(...)`, and the file is mounted at `/data.csv`. Put `$mount` in the `resources` array of `$client->beta->sessions->create(...)`, as in `resources: [$mount]`. The two named arguments are spelled `fileID` and `mountPath`. The snippet assumes PHP SDK 1.0.0 or later; on earlier versions most `::with()` calls also require a `type:` argument.